**Which keys can I read from `metadata` in an Inference hooks request? I was hoping for extra context there.**

None at present. In an Inference hooks frame, the JSON body that Anthropic posts to a Claude Enterprise organization's AI security server, `metadata` is a reserved extension map of string keys to string values, and today it is sent empty:

```json
"metadata": {}
```

Base no verdict logic on it. Your server should behave correctly in all three situations: the field is missing, the field is there, or it holds keys you've never seen. For context about a request, look at fields such as `actor`, `source`, and `messages`.